**Can we keep inference in the US with Claude Desktop on Microsoft Foundry?**

Yes, with one combination. For Claude Desktop on third-party (3P), the mode that routes inference to your configured provider, Foundry residency comes from the hosting option and deployment type you select when deploying the model. Deployments hosted on Azure have two types: Global Standard, which may run inference in any available region, and US Data Zone Standard, which keeps inference within the United States. Deployments hosted on Anthropic offer only Global Standard. So choose Hosted on Azure with US Data Zone Standard. Conversation history is stored separately, on the user's device and, for SSH remote sessions, on the remote host.